Many customers of a property-management startup use ChatGPT. The startup's developer wants her Model Context Protocol (MCP) server to hand them step-by-step inspection guides and to notify them when a tenant files a repair request.

Two official MCP extensions match those goals. Skills over MCP (`io.modelcontextprotocol/skills`) lets a client discover skills and read their instructions and supporting files. Events (`io.modelcontextprotocol/events`) lets a client subscribe to upstream events and receive them by poll, push or webhook. The community-maintained MCP Extension Support Matrix lists ChatGPT with partial support for Skills over MCP and with Events by webhook only. She builds the repair notices around webhook delivery and does not assume full Skills support for the guides. Both extensions need a declaration in the `extensions` field of client and server capabilities, and most listed Events implementations track the draft specification.